**A 400 error caused by the advisor's model**

A Claude Messages API request can fail with a 400 error because of the model chosen to advise. Once the request carries async tools content, meaning the wait tool, a running result for an unfinished call or a late result for an earlier one, the advising model needs async tools support too. The setting to check is the `model` configured for the advisor tool.